An HR lead at a clinic network wants to know when a contractor request should go to someone more senior. The worker-classification skill in the employment-legal plugin of Anthropic's claude-for-legal repository tells Claude to escalate a proposed engagement if any of these applies:

- The jurisdiction uses a strict test and the work is core to the company's business. Here the instruction is not to proceed without counsel review.
- The config notes a prior misclassification settlement or audit, which brings heightened scrutiny.
- The worker will supervise employees or have significant budget authority.
- The engagement is expected to exceed 12 months with no clear project endpoint.
- A prong (an element of a test) is contested and its outcome changes the classification.

Escalation follows the plugin's config file, `~/.claude/plugins/config/claude-for-legal/employment-legal/CLAUDE.md`, and any team-specific triggers recorded there also apply.